Three responsibilities remain with the company's own incident process when the kit is set up as in the fictional webshop example: setting incident severity levels, commanding incidents, and communicating with stakeholders. Claude does not run an incident under this arrangement, and its stakeholder communication goes no further than the on-call channel. The kit attaches to the existing process rather than replacing it. This scope is written into the example ONCALL.md policy of Anthropic's oncall-kit.